**`code_challenge` for Linked billing in Python**

`code_challenge` is the value made from the PKCE code verifier, a random secret that proves your back end started an approval. For the pushed authorization request to `auth.claude.com` in Claude Platform's Linked billing beta, Python can build it by hashing the verifier with SHA-256, encoding the digest as URL-safe Base64, and stripping the trailing `=` characters. Send it with `code_challenge_method` set to `S256`, along with `state`.

```python
import base64
import hashlib
import secrets

state = secrets.token_urlsafe(32)
code_verifier = secrets.token_urlsafe(64)
code_challenge = base64.urlsafe_b64encode(
    hashlib.sha256(code_verifier.encode()).digest()
).rstrip(b"=").decode()
```